A portfolio manager follows three sectors. This week one of them had no deals, and most deals in the other two kept their valuations private. She wonders what a summary slide can honestly show. The S&P Global funding-digest skill, in the anthropics/financial-services repository, handles both gaps in the open. A sector with zero funding rounds gets an explicit line on the slide, "No transactions recorded in [Sector] during the period", because absence of activity is itself informative.

When pre-money and post-money valuations are undisclosed for most transactions, the skill calls for three changes. A footer annotation notes the data limitation, the missing table cells show "—", and the Avg Pre-Money stat card switches to a different metric, such as Median Round Size.